**Helping donors grasp impact at a glance**

A single strong number with a sentence of explanation can convey a nonprofit's results faster than a full report. After drafting an impact report, Claude can select the 5-6 statistics that are most compelling and pair every one with a brief caption about why the figure matters. The user asks for this in the same conversation and specifies that the results should be shareable. What comes back is a set of social media posts built from the report's data.